"Why does my cash flow dip next month?" and "what changed our net worth most this year?" are two sample questions that PocketSmith says a user can put to Claude about their own financial data. The stated aim is to get past "what did I spend?" to unusual merchant and timing patterns, and to what spending says about a person's priorities. PocketSmith makes these claims in the Claude marketplace listing for its PocketSmith Complete Access connector.